**Q: I like to know what was really run before trusting a sample. For the openshell-policy quickstart, what ran where, and on which version of the code?**

Its README's status table reports two setups. On an Apple-silicon Mac with Docker Desktop and a containerized gateway, an earlier version of the code ran the demo against the Managed Agents API in `auto-within-ceiling` mode and exercised the kill switch on live sessions. Neither was run on Linux.

The current code ran on Linux x86-64 with Docker Engine, the same gateway and the CLI on the host. There, real NVIDIA OpenShell sandboxes were driven with `openshell sandbox exec`, using the real prover. `make enforce-check` also ran there, over plain HTTP because that network intercepts TLS, and it was not run on the Mac.